Mechanics at a bus depot keep one troubleshooting chat with Claude open for a whole shift. Their questions are short and so are the replies, but the input token count per request climbs faster than the visible transcript explains.

The missing share is earlier reasoning. In the Claude Messages API, Claude returns its reasoning in thinking blocks, which the app sends back with the history so that Claude keeps its earlier work. Those earlier blocks stay in the conversation and count as input. They take up context space even though their text is hidden by default.

Thinking block clearing is the feature that frees that space, and it is what the depot's developer should add for long chats. The app itself keeps sending blocks back unchanged, since they are required whenever it returns tool results.